An answer about lagging sales regions can arrive with a visual workflow whose steps the user can inspect, whose code the user can open, and which the user can change by describing the edit in plain language. Prophecy describes this result for the prompt "Which regions are behind on pipeline this quarter?" To get there, CRM exports and warehouse tables are pulled, records are cleaned and matched, and the user's own rules are applied. The tool doing this in Prophecy's example is its Claude plugin, Prophecy DataGPT.